"iOS Service Patterns" is an example file in the partner-built Zoom plugin, which sits in Anthropic's knowledge-work-plugins repository on GitHub. It belongs to the plugin's contact-center skill, at `partner-built/zoom-plugin/skills/contact-center/ios/examples/service-patterns.md`. The file contains Swift code for the Zoom Contact Center iOS SDK in five parts: Context Setup, Chat Pattern, Video Pattern, Scheduled Callback Pattern and Rejoin Pattern. Context setup, the first part, begins and ends with these lines:

```swift
let context = ZoomCCContext()
// ...
ZoomCCInterface.sharedInstance().context = context
```